A property management platform has a lead agent with a few helpers. Most days it handles small batches, but sometimes hundreds of lease files arrive together, and the developer is looking for a switch to turn on for big jobs.

Dynamic workflows in Claude Managed Agents (beta) cover this. A workflow run handles work with many pieces better than a roster, the list of agents a coordinator delegates to. Workflows are on by default on the `multiagent_20261001` type, unless `workflows` is `{"type": "disabled"}`. The recommended setup keeps them on and states in the coordinator's `system` prompt which tasks start a run. These Python arguments go to `client.beta.agents.create()`:

```python
system="For a batch of hundreds of leases, start a workflow run that reviews them in parallel.",
multiagent={"type": "multiagent_20261001",
            "subagents": {"type": "enabled", "predefined_agents": [{"type": "self"}]},
            "workflows": {"type": "enabled"}},
```

With workflows on, give the session a budget. Its amount is in cents, so "500" is $5.